**Our identity team says the Microsoft Entra ID connection to Claude Enterprise is done, yet none of our groups are showing up. What might we have missed?**

Check whether the provisioning app has been set up in your identity provider (IdP). The sync needs two pieces. The first is the identity provider connection: Claude Enterprise reads groups from the IdP, so with no configured connection there is no sync at all. The second is the provisioning app, which is the IdP side of the sync. Without it, groups don't push to Claude.

Both block group setup, and the connection prerequisite also calls for single sign-on to be enforced. A third blocker to confirm is that your domain is verified with claiming turned on.